**Fields and meaning of `agent.thread_message_received`**

`agent.thread_message_received` marks a message from another thread arriving on the thread whose stream carries the event. In Claude Managed Agents (beta) multiagent sessions a thread is one agent's context-isolated event stream. The sender is given by `from_session_thread_id` and `from_agent_name`, and the message by `content`. When the event shows up on the primary (session-level) stream, an agent has sent the coordinator either a report or a question, so it does not always contain finished work.